**A fix that does not show up in the preview**

A museum educator asks Claude to correct a caption that spilled out of its box, and she wants proof that the correction worked. Rendering images again from the existing PDF would show the old slide, since that PDF was made before the edit. The pptx skill in Anthropic's anthropics/skills GitHub repository tells Claude to rerun all four image-conversion commands after making fixes:

```bash
python scripts/office/soffice.py --headless --convert-to pdf output.pptx
rm -f slide-*.jpg
pdftoppm -jpeg -r 150 output.pdf slide
ls -1 "$PWD"/slide-*.jpg
```

The stated reason is that the PDF must be regenerated from the edited `.pptx` before `pdftoppm` can reflect the changes. `pdftoppm` reads `output.pdf`, so the LibreOffice conversion on the first line has to run again for the corrected caption to appear in the images.